**Q: Claude Opus 4.5 is supposed to accept prefills, yet the Messages API gives me a 400. What else can trigger that?**

Claude 4.5 and earlier models put limits on a prefill (the `assistant` message you place last in `messages` for Claude to continue). Two of them produce a 400 error.

The first is whitespace at the end of the prefill. Compare these:

```python
{"role": "assistant", "content": "The answer is "}   # 400: ends with a space
{"role": "assistant", "content": "The answer is ("}  # no trailing whitespace
```

The second is combining the prefill with structured outputs, which happens when the same request sets `output_config.format`. Send one or the other.

You don't have to guess which limit you hit. Each 400 error carries a `message` that states the cause, so read that first.